# Exchange accounts and on-chain wallets compared in `updateBatchInternalAccounts`

The tres-wallets-upload skill of the TRES Finance plugin for Claude Code creates both on-chain wallets and exchange accounts in Tres Finance with one TRES MCP mutation:

```graphql
mutation UpdateBatchInternalAccounts($internalAccounts: [InternalAccountInput]) {
  updateBatchInternalAccounts(internalAccounts: $internalAccounts) {
    internalAccounts {
      id
      name
      identifier
      parentPlatform
      status
    }
    validationResults {
      iaIdentifier
      validationResult {
        issueType
        errorMessage
      }
    }
  }
}
```

The response has the same shape in both cases: `internalAccounts` describes the accounts, and `validationResults` carries an `issueType` and `errorMessage` alongside an `iaIdentifier`. The variables sent for each entry differ.

| Variable | Exchange account | On-chain wallet |
|---|---|---|
| `name` | The account name | The wallet name, such as `Treasury Hot` |
| `identifier` | The account name again | The wallet address |
| `parentPlatform` | The exchange `id` uppercased, so `binance_exchange` becomes `BINANCE_EXCHANGE` | The network, such as `ETHEREUM` |
| `tags` | Sent | Sent |
| `enforceCollectTransactions` | `true` | `true` |
| `platformKeys` | A JSON string of credentials | Not included |

An exchange account repeats its name as the identifier because exchanges have no blockchain address. Its `platformKeys` value must be a string containing JSON, such as `"{\"api_key\": \"...\", \"api_secret\": \"...\"}"`, and not an object. The string is built by pairing each credential field's `mapping` with the value the user supplied.

Batching also differs. Queued exchange accounts are processed in a single batch call where possible, while an on-chain batch of more than 100 wallets is split into chunks of 50 that are sent sequentially.